# Limits of the **Claude Tag Admin** permission

The **Claude Tag Admin** permission, which a role in a Claude organization can include, doesn't cover every Claude Tag setting. Some settings still need an Owner of the Claude organization, and **Channels Claude can search** is one of them. A person with Claude Tag Admin who tries to change such a setting sees "You don't have permission to change this setting. Your previous setting is unchanged." and should ask an Owner.